**Claude Code: what it is for, where it runs, and which plans cover it**

Claude Code is Anthropic's coding product. The Claude Help Center sums it up in one line: "Use Claude in your terminal to write, review, and ship code." A terminal is the text window in which a developer types commands, and it is the setting that this description names.

The three verbs in the description cover different stages of software work. Writing is the production of new code or changes to existing code. Reviewing is the examination of code that has already been written. Shipping is getting finished code out the door. A person who thinks of Claude Code only as a code generator is looking at one of the three stages.

The terminal is not the only place to work, because Claude Code can be used in the cloud as well. Someone who asks whether Claude Code is strictly a terminal tool should be told that both settings exist.

Five Claude plans can be used with Claude Code, and they come in two groups. Pro, Max, and Ultra form the first group. Team and Enterprise form the second. The Help Center has one article for each group, so a Max subscriber looks for the guidance on Pro, Max, or Ultra plans, while a person whose company has an Enterprise plan looks for the guidance on Team or Enterprise plans.